**Can I add someone to a Claude Enterprise group by email address?**

The Admin API identifies the person by `user_id`, so look up their ID first; the member endpoints let you find members by email address. Then call `POST /v1/organizations/rbac_groups/{rbac_group_id}/members` using an Enterprise Admin API key with the `write:rbac_groups` scope. The Python SDK call:

```python
client = anthropic.Anthropic()

member = client.beta.organization.rbac_groups.members.add(
    "rbac_group_01UvWxYzAbCdEfGhIjKlMn", user_id="user_01AbCdEfGhIjKlMnOpQrSt"
)
print(member.user_id, member.email)
```

It returns an `rbac_group_member` object, which includes the email. The user has to belong to one of your enterprise's organizations already or you get 404. Someone already in the group, or a group managed by your identity provider (`scim`), produces 400.